Knowing a property's name is enough to read it from a Claude API response in Go, even when the response struct declares nothing for it. With the Anthropic Go SDK, the work has two steps: index a map by the name, then ask the entry for its raw JSON text. The map is `JSON.ExtraFields` and the method is `Raw()`.

```go
raw := message.JSON.ExtraFields["my_field"].Raw()
```

In that line, `message` can be a response struct such as the result of `client.Messages.New()`, `my_field` is a placeholder, and `raw` is a string.